An engineer at a conference organizer wants the company's Windows app to react to whatever happens in a meeting's text panel: new posts, edits, removals and shared files. She asks where to begin.

The Windows Meeting SDK chat example in the Zoom plugin for Claude (anthropics/knowledge-work-plugins) makes its first step a chat event listener. This is a class that inherits from `ZOOMSDK::IMeetingChatCtrlEvent` and overrides its callbacks, which the Zoom Meeting SDK calls as chat events occur. The example overrides eight: `onChatMsgNotification`, `onChatStatusChangedNotification`, `onChatMsgDeleteNotification`, `onChatMessageEditNotification`, `onShareMeetingChatStatusChanged`, `onFileSendStart`, `onFileReceived` and `onFileTransferProgress`. The declaration opens like this:

```cpp
class MeetingChatEventListener : public ZOOMSDK::IMeetingChatCtrlEvent {
public:
    MeetingChatEventListener() = default;
    virtual ~MeetingChatEventListener() = default;

    virtual void onChatMsgNotification(
        ZOOMSDK::IChatMsgInfo* chatMsg,
        const zchar_t* content
    ) override;
    // ...the other seven overrides follow
};
```

In the second step, an instance is passed to the chat controller's `SetEvent`.